`BetaManagedAgentsBudgetLimit` is an object in the beta Sessions API for Claude Managed Agents that sets a hard spend ceiling on a session. The ceiling is the value `max_list_cost`. Once the session's tracked list cost reaches that value, the session stops issuing new model requests. A Managed Agents budget's amount is expressed in cents, so "500" means $5.